A team of economists at an agency asks Claude to install analysis packages during long tasks, and their administrator, Dana, wants to decide which outside sites those installs may contact. In Claude for Government, that control is the egress allowlist for Claude Desktop, a list of hosts that certain tools may reach over the network. Dana manages it with the **Allowed network hosts** setting on the Config page.

The list takes three kinds of entry. An exact hostname permits that host, a wildcard pattern such as `*.example.com` covers matching hostnames, and `*` allows all outbound traffic. Dana adds the hostnames of the package repositories her economists use.

The setting does not cover everything the app sends. Web search and connector traffic fall outside it, and on Windows it does not confine shell commands in Code sessions.